An event-planning app keeps a local transcript so it can rebuild a conversation if the server returns a 404 error. A long message thread has just been summarized and restarted, and the developer must decide which identifier to track and where the saved transcript begins.

Under threshold compaction (beta headers `message-threads-2026-08-12` and `compact-2026-01-12`), a thread that reaches its token trigger yields a `compaction` block with a summary, and the app creates a new thread from it. The new thread continues from the `id` of its own first response. The `id` of the response that delivered the summary is unusable, since the API did not store it.

The app's copy of the conversation now opens at the `assistant` message containing the block. After a 404, replay starts there. This holds on the Claude API, Claude Platform on AWS, and Claude in Microsoft Foundry.